**Avoiding slow or over-eager email listeners**

Under 1 second is the speed target for the logic of an event-triggered TypeScript script in the email-agent demo of anthropics/claude-agent-sdk-demos. Unnecessary work is avoided by returning as soon as an email fails a check, and false positives are reduced by making those checks specific:

```typescript
if (!email.from.includes("boss@company.com")) return;

const subject = email.subject.toLowerCase();
if (!subject.includes("urgent") && !subject.includes("asap")) return;
```

Filtering code deserves the most attention in thorough testing. These points are the Claude Agent SDK demo's best practices for a listener's `handler` function.